Captains on a fishing charter platform want a catch-by-month chart saved to their trip page. Claude draws it with matplotlib and saves `output.png` in the sandbox, but the developer's server has no copy.

Files that Claude saves to its output directory with the Claude API's code execution tool come back as IDs inside the tool result, and the Files API downloads them. Given a Python SDK `client` and a `response` from a request that included `code_execution_20250825`:

```python
for item in response.content:
    if item.type == "bash_code_execution_tool_result":
        if item.content.type == "bash_code_execution_result":
            for output_block in item.content.content:
                file_id = output_block.file_id
                name = client.files.retrieve_metadata(file_id).filename
                client.files.download(file_id).write_to_file(name)
```

The two type checks locate the Bash results, `retrieve_metadata` supplies the filename, and `write_to_file` saves the bytes. Only files at the top level of `$OUTPUT_DIR`, the directory each Bash call receives, are captured. A chart written elsewhere stays in the container and yields no `file_id`.